**Q: We locked down browsing for the Code tab in Claude Desktop, and now Claude can't open localhost pages in Cowork. Aren't those separate?**

They share one browser. The built-in browser in Cowork and chat is the same as the Code tab's Browser pane, and each browsing managed setting restricts more in Cowork and chat than in the Code tab:

- With `browserExternalPageTools` set to `"disabled"`, Claude's tools can't open, read, or act on pages in the built-in browser, localhost included. Users can still browse in it themselves.
- With `disableBrowserExternalNavigation` set to `true`, the built-in browser is off for both users and Claude, and that covers localhost pages as well.